**We pay for Claude, so we can just switch on the Salesforce in Claude beta, correct?**

Not quite. A paid plan is one of two conditions. Anthropic's announcement of September 15, 2026 says the Salesforce in Claude beta is on all paid Claude plans, for organizations that Salesforce approves through its beta sign-up. Your plan qualifies as long as it's a paid one, but your organization also has to go through Salesforce's beta sign-up and be approved. That approval decision belongs to Salesforce. Salesforce in Claude is the plugin, built with Salesforce, that brings a seller's accounts, opportunities, and pipeline into Claude.